A maintainer of a Model Context Protocol (MCP) SDK is asked by his employer why the project needed a fixed schedule at all, given that rules for proposals and SDKs already existed. He wants an accurate explanation.

SEP-3398, the MCP process proposal accepted on 2026-10-14, named two gaps. First, the guidelines for SEPs (MCP proposals) defined sponsorship, review, acceptance, and finalization, but did not connect those stages to a recurring release calendar. Second, the SDK tiering policy expected Tier 1 SDKs to support a specification before its release, with timelines agreed separately for each release. Explicit milestones make that coordination predictable. Contributors learn when priorities are set, when a proposal can receive a decision, and when implementations must be ready, and that last point lets him plan his SDK work ahead.